A bookkeeping app's first design puts everything its agent learns in one shared place: each customer's preferences, general accounting knowledge, and notes on individual projects. The developer expects many sign-ups and wonders whether that single pile will hold up.

Splitting it is the better layout. Claude Managed Agents keeps knowledge across sessions in memory stores (beta), and every store has its own limit of 10,000 memories. One large general-purpose store makes all customers and topics share a single allowance. Smaller purpose-built stores each get their own, which lowers the chance that any one fills up.

For this app that means one store for each user, one for shared domain knowledge such as accounting conventions, and one for project-specific context. The split matters because a full store rejects writes to new memories, although its existing memories remain readable and editable.